Retained data in an Enterprise Frontier Safeguards (EFS) bucket survives after Anthropic's access is withdrawn, and it goes away only when the customer deletes it. The KMS key persists as well, as do the bucket itself, its lifecycle rules and its policy. The action that withdraws access while leaving these resources in place is deleting the EFS CloudFormation stack.